**Q: What server tool counters does Managed Agents report? I want to alert when fetches or searches spike.**

A: The `session.usage` event in Claude Managed Agents, a cumulative usage snapshot for the session, has a `server_tool_use` field with two counts: `web_search_requests` and `web_fetch_requests`.

An alert on searches can use `web_search_requests`. An alert on fetches can't rely on `web_fetch_requests`, because that count is informational and currently always 0. Web fetch is not metered, so the counter stays at zero no matter how many pages the agent retrieved. A zero in that field is therefore neither a bug in your integration nor evidence that the agent skipped fetching.